**Q: I keep pasting the same notification hook into each project's Claude Code settings. Can I set it once?**

Put it in `~/.claude/settings.json` in your home directory. That file has the same format as a project's `settings.json`, covering permissions, hooks, model and environment variables, and it is meant for settings you want in every project, like allow rules, a preferred model or a notification hook. Note its rank: it sits below the project's settings files, the `--settings` flag and managed settings. For most single-value keys, such as `model`, Claude Code uses the highest-ranked value, so a project can override your preferred model. Most lists, such as `permissions.allow`, merge across files.